An inference profile ID is the value that names an agent's model when the agent is defined in Terraform for Claude Managed Agents on Amazon Bedrock. This applies to the Anthropic Terraform provider (beta) configured with `platform = "bedrock"`. One such ID is shown here:

```text
us.anthropic.claude-sonnet-5-5
```